For 2D and 3D data visualization, DevExpress WinForms has the Chart Control, whose class is `DevExpress.XtraCharts.ChartControl`. Its elements form a hierarchy of `ChartControl`, `Diagram`, `Series` and `SeriesView`. A developer looking for Claude marketplace coverage of that hierarchy and of binding data to a chart will find it in the Dx Winforms plugin from DevExpress, under the skill name `devexpress-winforms-charts`.